Taking over a weather-alert newsletter's backend, a new hire finds that the previous owner sent regional summaries to Claude in bulk and left no record of the jobs. He wants a throwaway Go program that writes every job's identifier to the terminal.

Those jobs are message batches from the Message Batches API, and the Claude Go SDK lists them with `client.Messages.Batches.ListAutoPaging`. The pattern has three steps: create the iterator with `anthropic.MessageBatchListParams`, loop on `iter.Next()` while reading `iter.Current().ID`, then check `iter.Err()`.

```go
iter := client.Messages.Batches.ListAutoPaging(ctx, anthropic.MessageBatchListParams{Limit: anthropic.Int(20)})
for iter.Next() {
    fmt.Println(iter.Current().ID)
}
if err := iter.Err(); err != nil {
    log.Fatal(err)
}
```

The final check belongs in even a quick script, because `iter.Err()` is where a listing failure is reported. A printed ID can then be passed to `Get`, `Cancel` or `ResultsStreaming`.